The operations head of a consulting firm wants Claude to read public articles as text, while staying out of the app's browser. In Claude Desktop on third-party (3P), version 20.3155.0 or later, she set the egress allowlist `allowedEgressHosts` to one object entry for Web Fetch, yet Claude still opens sites in the built-in browser.

The built-in browser, previewed pages, and MCP Apps follow only entries that aren't objects. With an all-object list, they treat it as unset, so it limits neither the sites Claude opens in the browser nor what previewed pages load. The fix is a plain entry, `"none.invalid"`, which matches no website:

```json
[
  { "host": "*", "tools": ["WebFetch"] },
  "none.invalid"
]
```

She also leaves `builtinBrowserAllowedDomains` empty. Together these keep all three features closed.